**Q: I've used Claude for a long time and have opinions about its safety filters, including how confusingly I think they're explained. Does Anthropic want to hear that, and how?**

Yes, and email is the channel Anthropic encourages for it. The invitation covers both things you mention: the safety measures themselves, such as detection models, safety filters on prompts and enhanced safety filters, and the way Anthropic explains those measures to users. Anthropic says user feedback plays a key role in helping it improve its safety systems. It acknowledges that the features are not failsafe and may produce false positives or false negatives, and it welcomes any feedback you have.